**Community connectors in Claude**

A Community connector is a connector in Claude's Connectors Directory that a third-party developer built. Anthropic screens it before it is listed but has not reviewed it in depth. The tools that the developer makes available are outside Anthropic's control, and Anthropic can't guarantee that they will work as intended or that they won't change. For that reason, users should connect a Community connector only when they trust the developer behind it.